**`incomplete: true` in a Resumable Messages stream**

`incomplete: true` marks a block that closes unfinished in the stream of a Resumable Messages request. Resumable Messages is the beta Claude API feature for continuing a paused turn, and its requests should be streamed, as other long requests are. An application that assembles the response from stream events leaves any block with this mark out of `content`. SDK users read the final message instead, for example with `stream.get_final_message()` in Python. Its fields match those of a response without streaming.